# Decision Guide: Matching a Front-Office Need to a Claude Use Case

Anthropic's guide "The AI investment firm" lists four main ways that analysts and deal teams use Claude for research and diligence. The situations below show which one fits a given need.

**A workbook needs to be changed or created.** This falls under updating and building models in Excel.

**A company is reporting earnings tonight.** Processing events overnight is the match. A scheduled agent uses connectors (links for pulling data from other systems) to read the release, transcript and filings. It checks the results against consensus and against the team's model, then updates that model and drafts a first-take note. In the morning the analyst has a marked-up model and a note to edit before the market opens. Anthropic points to its financial services plugins as a starting point for these steps.

**The answer may lie in the firm's documents or vendor data.** Researching the team's archives covers this. Claude Enterprise connects to the research management system, vendor data and internal document search, and the answers cite multiple sources as a result.

**The question is open-ended.** Assessing a founding team and sizing a market are the guide's examples, and they belong to the fourth use case: conducting deep research, diligence and red-teaming. An agent divides the question into subquestions and searches independent sources for evidence. The deliverable is a cited report or a diligence checklist with findings.

**A pitch or investment-committee meeting is coming up.** The fourth use case applies again, through red-teaming. Claude can follow a red-team skill and argue the bear case, meaning the negative view, against the thesis the team itself holds.